A developer starting on the Zoom REST API can follow seven ordered steps that begin with preflight checks in a file named `RUNBOOK.md`. After those checks come learning how the API is designed, configuring authentication and creating a first meeting. The last three steps are handling rate limits, setting up webhooks and troubleshooting problems. This sequence is called the Quick Start Path, and it belongs to the `build-zoom-rest-api-app` skill of the partner-built Zoom plugin for Claude in Anthropic's knowledge-work-plugins repository.